Before new data goes into an open investigation log, Anthropic's Employment Counsel plugin (employment-legal, in the GitHub repository anthropics/claude-for-legal) has Claude follow a set order. The plugin configuration at `~/.claude/plugins/config/claude-for-legal/employment-legal/CLAUDE.md` is loaded first. The `internal-investigation` reference skill is loaded next, and Claude runs Mode 2 (Add data) from it. These are steps 1 and 2 in the instructions of the `investigation-add` skill.